# Planned loss of thinking versus a hidden bug

Writing your own summary of a long conversation with `claude-sonnet-5-6` is a case where you plan for thinking blocks to be dropped. Carrying live conversations through while you repair a change in their history is a temporary need. Both are sound reasons to let the Claude API discard invalid thinking. Masking an edit your code repeats is not, so fix that edit. The control is `thinking.block_binding.prefix_mismatch_behavior` set to `"drop_block"`, under the beta header `thinking-binding-controls-2026-08-01`, and it becomes unnecessary when the history no longer contains the invalid blocks.